**Q: Glean gave me a document's text as an array of strings rather than one block. I figure I just join them in order to get the whole document. Is it that simple?**

Yes. In a Glean `/getdocuments` response, `content.fullTextList` holds the document's plain text in reading order, split into segments, and concatenating them gives the full text. The enterprise-search skill's API reference in anthropics/claude-tag-plugins adds that the segments are sections or chunks whose boundaries are backend-specific, so one backend may split a document differently from another. Its example joins the segments with newlines after checking for an error entry:

```bash
jq -r '.documents["12345"] |
  if .error then "ERROR: \(.error)"
  else .content.fullTextList | join("\n")
  end'
```